**Granting Claude Design Admin on an Enterprise plan**

Claude Design Admin, which covers managing design systems in the standalone Claude Design app, is granted through a custom role:

1. Go to Organization settings > Roles and create or edit a custom role.
2. In the "Admin permissions" tab, find Claude Design Admin under Product admin and set it to "Can manage."
3. Assign the role to a group; its users inherit the permission.
4. Set each user's role to "Custom."